To get a brief description of where a piece of text fits in its document, send Claude both the piece and the original document in the same prompt, and ask for a short situating snippet. Repeat the request for every chunk that the document was split into, so each chunk receives a snippet of its own. This per-chunk exchange is how contextual retrieval operates, a method for retrieval-augmented generation (RAG) taught in the "Claude with Amazon Bedrock" course on Claude Academy.